A systems administrator at a hospitality group tracks certificate expiry dates for her MCP tunnels in a hand-edited spreadsheet. The team's existing tooling already lists certificates, and she wants to know which values it could fill in for her.

That tooling calls List Tunnel Certificates, the deprecated Admin API beta endpoint. An example entry in its `data` array looks like this:

```json
{
  "id": "tcrt_01JmWq4ZxnBvR7tKpY2sLdH9",
  "archived_at": "2024-11-01T23:59:27.427722Z",
  "created_at": "2024-10-30T23:58:27.427722Z",
  "expires_at": "2024-10-30T23:58:27.427722Z",
  "fingerprint": "9f86d081884c7d659a2feaa0c55ad015a3bf4f1b2b0b822cd15d6c15b0f00a08",
  "tunnel_id": "tnl_01Hx9Kp2RtQvMn3sWbYdLcF8",
  "type": "tunnel_certificate"
}
```

She can map `expires_at` to her date column, and use `id`, `fingerprint` and `tunnel_id` to identify each row. The example also carries `created_at`, `archived_at`, and `type` set to `"tunnel_certificate"`. The endpoint will be removed after a migration window, so long-term automation belongs on `/v1/tunnels` on the Claude API.